Olu inherited a memory store with many nested folders of project notes. He wants an overview of what sits directly inside the projects folder, but his Terraform listing returns every memory at every level.

That is the default behavior of the `anthropic_beta_memories` data source in the Anthropic Terraform provider (public beta). Its `depth` argument sets how far below `path_prefix` to list, and the default `0` lists every memory below the prefix. Passing `1` lists only the direct children. Deeper memories are then grouped into `memory_prefix` items.

```hcl
data "anthropic_beta_memories" "overview" {
  memory_store_id = "memstore_..."
  path_prefix     = "/projects/"
  depth           = 1
}
```

With `depth = 1`, the list can mix two kinds of entry. Olu tells them apart by each item's `type`, which is either "memory" or "memory_prefix".